"Has the history I saw last time only grown?" For Access Transparency events on Claude Platform, answering that takes the signed checkpoint saved from the previous verification and a newer checkpoint from the organization's beta transparency log. The evidence connecting them is a consistency proof, which demonstrates an append-only extension where no entry was dropped or modified. Keeping checkpoints is the customer's part of the arrangement, because the defense against rewritten history comes from those stored copies.